**Q: Some of my memory store calls on Amazon Bedrock come back with the memory's text and some don't. What decides that?**

The optional `view` query parameter decides it. On the Claude API's beta memory endpoints on Amazon Bedrock, `view` (type `BetaManagedAgentsMemoryView`) controls whether a `memory` or `memory_version` in the response includes its `content`. With `full` the text is included, and with `basic` the `content` of a memory is `null`.

When you omit `view`, the default depends on the kind of operation:

| Operation | Default `view` |
|---|---|
| retrieve | `full` |
| list | `basic` |
| create | `basic` |
| update | `basic` |

A retrieve call therefore returns the text without any extra parameter, while list, create and update calls leave it out unless you set `view=full`. List operations that use `full` return at most 20 items per page.